# Decision guide: work that continues while you do something else

Claude Code offers several ways to let work run or wait. The notes on each option reflect Claude Code 2.1.359 (January 5, 2027).

**Must the work outlive the session?** In the Claude Desktop app, a `/loop` stops when its session ends, and a scheduled task keeps running. Choose `/loop` for repetition that matters only during the session, and a scheduled task for anything longer. Version 2.1.359 made Claude state this distinction in Desktop when cloud scheduled tasks aren't available.

**Do you need to know when a scheduled task can't run?** In Claude Code on the web, the release extended scheduled task notifications. You can also be told when a setting keeps your task from running, for example when your admin turns off scheduled tasks.

**Does the task depend on connectors?** Claude can create a scheduled task during a session in Claude Code on the web. If the task was saved without the connectors that Claude wanted for it, a card was added that offers to add them. The card appears often, not always.

**Are you waiting for checks on a GitHub pull request?** A cloud session in Claude Code on the web can watch the pull request. Hearing that its checks had passed could take up to three minutes before 2.1.359, which cut the usual wait to seconds.

**Is the long job running on an MCP server?** Follow it as a background MCP task. The release put the server's status message in `/tasks` during the run, and showed it instead of the raw task ID on completion.